**Q: The `redirect_uri` from Claude Code comes with a port my authorization server has never seen, so my exact match rejects it. Bug?**

It's expected. Claude Code is a native OAuth client, and native apps bind an ephemeral port at runtime. The `redirect_uri` it sends therefore carries a port that your authorization server can't know in advance. Your `/authorize` endpoint checks the requested `redirect_uri` against the `redirect_uris` in the Client ID Metadata Document (CIMD), the document it fetches from Claude's `client_id` URL. For loopback IP values such as `http://127.0.0.1/…` and `http://[::1]/…`, make that comparison with the port ignored, as RFC 8252 section 7.3 describes. Redirect URIs that aren't loopback should still be matched exactly against the document.